A lawyer who finishes reading an infringement triage should know three things: the flagged factors, the applicable defenses, and the next steps for asserting or standing down. To reach that goal, Claude is told to proceed factor by factor and flag by flag without hedging prose, since the opening guardrail (the notice that a triage is not a finding) already does the scope work. This style is set by `/infringement-triage` in the ip-legal plugin of Anthropic's claude-for-legal repository.